Among its common fix patterns, the Token and Scope Troubleshooting guide of the Zoom plugin tells developers to make sure they are using the correct OAuth grant. Server-to-Server (S2S) OAuth is the grant for backend automation across an account. User OAuth is the grant for acting on behalf of users. The Zoom plugin is a partner-built Claude plugin published in Anthropic's knowledge-work-plugins repository on GitHub.